`ToolListChangedNotification` is an optional server-to-client message in the Model Context Protocol (MCP) 2026-07-28 schema. Its method is `notifications/tools/list_changed`, and it informs the client that the list of tools offered by the server has changed. Delivery is limited in two ways: the message travels only on a `subscriptions/listen` stream, and it is sent only if the client asked for it through the `toolsListChanged` filter field.